**Q: I'm writing one small wrapper that updates Managed Agents sessions on the direct Claude API, on AWS and on Google Cloud. Does each platform need its own version and beta header values?**

One set works as shared code. Anthropic's Update Session examples for Claude Platform on AWS and for Google Cloud (Anthropic managed) send the same three headers as the example for `api.anthropic.com`:

```bash
-H 'Content-Type: application/json' \
-H 'anthropic-version: 2026-10-21' \
-H 'anthropic-beta: managed-agents-2026-04-01'
```

The per-platform part of your wrapper is the URL, the authentication and the workspace. The direct call uses an Anthropic API key as a Bearer token. The AWS call uses SigV4 signing plus the `x-amz-security-token` and `anthropic-workspace-id` headers. The Google Cloud call uses a Bearer token from `gcloud` and has the workspace ID in its path.